**Q: How do I call the Safety Cases API from Claude Models on Google Cloud (Anthropic managed)? Which role, which URL?**

After the Compliance API is turned on, three things need to be in place for the Safety Cases API, which is in beta on this platform:

- **Permissions:** The caller needs the IAM permissions for Safety Cases. The role `roles/claude.admin` includes them. They cover every workspace, so grant them to few people.
- **URL:** Take the base URL without the workspace and append the API path, for example `/v1/compliance/review/cases`.
- **Credentials:** Authenticate with your Google Cloud credentials.

Sample code written for the Claude API sends Claude API credentials to `https://api.anthropic.com`. Replace both the credentials and the base URL with your Google Cloud ones.